Nonexistent beta values and real ones that the organization is not enabled for cannot be told apart by the Claude API's error text, since both get the same wording. When debugging, consider both possibilities. The response is a 400 of type `invalid_request_error`, and its message names the header involved: ``Unexpected value(s) `<value>` for the `anthropic-beta` header.``